# Who can reach the MCP Inspector web backend

The web client of the MCP Inspector runs on a backend process that spawns other processes and holds OAuth tokens. Anyone who can reach that backend can drive it, so several environment variables govern access to it.

The first layer is the network address. `HOST` sets the bind host and defaults to `127.0.0.1`, while `CLIENT_PORT` sets the port of the web UI and defaults to `6274`. A wildcard host, meaning `0.0.0.0`, `::` or any equivalent spelling, cannot be bound through `HOST` alone: it also needs the explicit opt-in `DANGEROUSLY_BIND_ALL_INTERFACES`.

The second layer is the session token, which is checked on `/api/*` requests. Each launch generates a random one. When a stable value is more convenient, `MCP_INSPECTOR_API_TOKEN` pins it. The v1 name `MCP_PROXY_AUTH_TOKEN` is deprecated and takes effect only while the newer variable is unset. `DANGEROUSLY_OMIT_AUTH` removes the token check altogether, and only the values `true` and `1` do so.

Origins form the third layer. `ALLOWED_ORIGINS` takes a comma-separated allow-list. Its value replaces the default list instead of being merged into it, so the variable has to name every origin that should be allowed.

```bash
MCP_INSPECTOR_API_TOKEN="$MY_TOKEN" CLIENT_PORT=7000 mcp-inspector
```

This launch keeps the loopback bind, moves the UI to port 7000 and uses a fixed token.

**Warning:** `DANGEROUSLY_OMIT_AUTH` and `DANGEROUSLY_BIND_ALL_INTERFACES` must never be set together. That pairing exposes the backend on every interface with no token check in front of it.